An electronics teacher is drafting a checklist of the basic instructions that her students' gadgets should handle from the Claude desktop app. The Hardware Buddy BLE Protocol, which those apps speak over Bluetooth LE, includes these desktop commands, each paired with the acknowledgment that the device returns:

| Command | Effect | Reply |
| --- | --- | --- |
| `{"cmd":"status"}` | no payload | a status response |
| `{"cmd":"name","name":"Clawd"}` | sets the device display name | `{"ack":"name","ok":true}` |
| `{"cmd":"owner","name":"Felix"}` | sets the owner name | `{"ack":"owner","ok":true}` |
| `{"cmd":"unpair"}` | erases stored BLE bonds | `{"ack":"unpair","ok":true}` |

Each reply's `ack` repeats the command's `cmd`, because any desktop command with a `cmd` field expects a matching ack. The status command differs in that its reply adds a `data` object describing the device.